Moving from Airflow 2 to Airflow 3 is a job for which a Claude plugin provides a guided path. Automated linting rules from Ruff power that path, by the account of the plugin's marketplace listing. The plugin is Astronomer Data Agents, a data engineering toolkit for Apache Airflow and Astronomer that lists this 2-to-3 migration as a key capability.